# Walkthrough: a first release, followed by an inventory check

This walkthrough uses the Python SDK against the Plugins API, which is limited to Claude Enterprise organizations and needs an Enterprise Admin API key. Publishing requires the `write:plugins` scope, and listing requires `read:plugins`.

First, record which organization-owned plugins exist. The iteration fetches additional pages on its own:

```python
client = anthropic.Anthropic()

before = {p.id for p in client.organization.plugins.list(owner_type="organization", limit=20)}
```

Next, publish the archive:

```python
with open("dist/sales-toolkit.zip", "rb") as archive:
    plugin = client.organization.plugins.create(
        files=[archive],
        release_notes="First release",
    )

print(f"id: {plugin.id}")
print(f"served_version_id: {plugin.served_version_id}")
```

This sends `POST /v1/organizations/plugins`. Provided the archive meets the upload requirements, that single request creates the organization-owned plugin and its first version, and the first version is made the served version (the one members get). In the returned plugin, `served_version_id` and `latest_version_id` hold the same `pluginver_` ID.

The response shows `"name": "sales-toolkit"`, `"display_name": "Sales Toolkit"`, a `description` and `"manifest_version": "1.4.0"`. The code passed none of them, since all four are read from the uploaded files. If content scanning is on, `content_scan.status` reads `processing` while `assessment` and `reason` are `null`, and the verdict follows asynchronously.

Later, list again to see what has appeared since the first snapshot:

```python
for p in client.organization.plugins.list(owner_type="organization", limit=20):
    if p.id not in before:
        print(f"{p.id}: {p.name}")
```

Comparing IDs is the dependable method. A `created_at[gt]` filter can miss entries, because a plugin might join the list with a `created_at` older than the earlier listing.

Before scheduling this script, plan for the fact that the SDK can resend a failed upload by itself.